**Entering existing worktrees and clearing squash-merged ones in Claude Code**

Agent worktrees whose PR was squash-merged used to be kept indefinitely, until Claude Code 2.1.105 (April 13, 2026) made stale worktree cleanup remove them. That version also provided a way to move into a worktree that was already present, provided it belonged to the current repository. The way to do so was the new `path` parameter on the `EnterWorktree` tool.